# Configuration review: "block every MCP server we didn't provide"

**Product:** Claude Desktop on third-party (3P), managed configuration

Proposed change:

```json
{
  "isLocalDevMcpEnabled": false
}
```

**Comment 1: what this achieves.** Users can no longer add local MCP servers in Settings. The key also stops local MCP servers inside user-added plugins and marketplace plugins, unless Claude Code's own managed settings take precedence over the app's restrictions.

**Comment 2: what still loads.** Because `isDesktopExtensionEnabled` is unset here, these remain allowed:

- servers in `managedMcpServers`
- servers of plugins in the organization plugins directory, local ones included, but not `.mcpb` or `.dxt` files
- remote servers bundled by other installed plugins, from our marketplaces or from users
- in Code sessions, remote servers that users define in Claude Code's own configuration
- in Code sessions on Claude Desktop 20.24353.0 or later, local servers of plugins we require or install automatically from `allowedPluginMarketplaces`

**Comment 3: bundled servers.** `allowedPluginMcpServers` takes a list of URL patterns and limits plugin-bundled servers to the ones we name. An empty list admits none. Separately, an explicit `isDesktopExtensionEnabled` of `false` stops the local servers of required or automatically installed plugins in Code sessions.

Stricter revision:

```json
{
  "isLocalDevMcpEnabled": false,
  "isDesktopExtensionEnabled": false,
  "allowedPluginMcpServers": []
}
```

If we depend on a server that a plugin bundles, fill the list with URL patterns and don't leave it empty.

**Comment 4: remaining gap.** The change description claims that plugins can no longer run programs on the device. Please remove that claim. `isLocalDevMcpEnabled` doesn't stop the hooks of user-added or marketplace plugins, and in Code sessions it doesn't stop their language servers. Both run programs on the device.